A nonprofit's volunteer-scheduling assistant may consult the pricier model at most eight times per chat, and its developer is searching for the parameter that enforces this.

The advisor tool (beta, Messages API), which lets an executor model consult an advisor model, has no conversation-level cap; `max_uses` limits a single turn. The application counts calls itself and removes the tool from `tools` at its ceiling, once no advisor call is pending. Past `advisor_tool_result` blocks stay in the history, and the `advisor-tool-2026-03-01` header is still sent. In Python:

```python
advisor_calls += sum(1 for b in response.content
                     if b.type == "server_tool_use" and b.name == "advisor")
if advisor_calls >= 8 and not advisor_call_pending:  # the app's own flag
    tools = [t for t in tools if t["name"] != "advisor"]
```

If the history has thinking blocks, the removal can cause a 400 error unless `thinking.block_binding.prefix_mismatch_behavior` is `"drop_block"` from that request onward (beta header `thinking-binding-controls-2026-08-01`).